Claude's tone in a furniture maker's support-team Slack channel shifted overnight, and the team lead wants to know whether someone rewrote its guidance for that channel or in a shared configuration attached to it.

Claude Tag's Activity Feed events answer the "where" question. Changed instructions appear as `system_prompt_addendum` in `updated_fields`, and two events use that name:

* `ccr_agent_updated` means the `instructions` setting of a channel or workspace changed.
* `ccr_agent_proxy_profile_updated` means the instructions of a Bundle changed. A Bundle is the attachable configuration that event names call a proxy profile, and its `id` is in `profile_id`.

Check the event type, because the field name alone is ambiguous. The `ccr_agent_proxy_profile_updated` event doesn't hold the instruction text, so it shows that an edit happened without showing the wording. The Claude Tag API is a beta for Claude Enterprise organizations only.